# Pre-flight checklist for `POST /v1/agents`

Run through this list before sending a raw HTTP request that creates an agent in Claude Managed Agents (beta). The reference body is a minimal agent:

```json
{
  "name": "Coding Assistant",
  "model": "claude-opus-5-6",
  "tools": [
    {
      "type": "agent_toolset_20260401",
      "default_config": { "permission_policy": { "type": "auto" } },
      "configs": [
        { "name": "web_fetch", "enabled": false },
        { "name": "web_search", "enabled": false }
      ]
    }
  ]
}
```

**Headers**
- [ ] The beta header reads `anthropic-beta: managed-agents-2026-04-01`.
- [ ] The version header reads `anthropic-version: 2026-10-21`.

**Top level of the body**
- [ ] A `name` is present.
- [ ] The `model` field names a model, for example `claude-opus-5-6`.
- [ ] The `tools` array contains the agent toolset entry, whose `type` is `agent_toolset_20260401`.

**Inside the toolset entry**
- [ ] The `default_config` value is an object, and a setting such as `permission_policy` is placed inside it.
- [ ] The `configs` value is an array, and each item picks out a single tool by `name`, as `{"name": "web_search", "enabled": false}` does.

**Plan for paused tool calls**
- [ ] You know that the `auto` permission policy can hold a tool call until you approve it.
- [ ] If the run will be unattended, your code answers paused calls with `deny`.
- [ ] No part of your code answers `allow` to every paused call.

A successful request returns an object such as `{"id": "agent_abc123", ...}`.